**Q: Gateway setup for Claude Desktop on 3P. Which keys? And where's the stream timeout? I don't see one under `inferenceGateway`.**

Gateway connection keys in Claude Desktop on 3P (third-party) include these four:

- `inferenceGatewayBaseUrl` (Gateway base URL)
- `inferenceGatewayApiKey` (Gateway API key)
- `inferenceGatewayAuthScheme` (Gateway auth scheme)
- `inferenceGatewayAutoModeServerChecks` (Server-side Auto mode checks)

The timeout didn't turn up because its name has no "Gateway" in it. The key is `inferenceStreamIdleTimeoutSec`, shown in the app as Stream idle timeout.

Of these five Connection keys, four have the Admin Console badge and so also work with an Admin Console deployment. `inferenceGatewayApiKey` is the exception and carries no badge.